# Worked example: reading `rm` targets the way Claude Code does

Claude Code protects certain directories, called critical paths, from `rm` and `rmdir`. Several of its rules look at what a target would become once the shell has processed it. This example walks through four commands.

**Step 1: `rm -rf "$1"/*`.** Nothing in the command supplies `$1`, so it expands to a removal from the filesystem root, and Claude Code flags it. `$@` is treated alike. An ordinary variable with a glob or trailing slash directly under it, as in `rm -rf "$DIR"/*`, is flagged because an empty `DIR` has the same result.

**Step 2: `rm -rf "$TMPDIR/mnt"`.** Remove the variable's value and `/mnt` is what remains. The rule covers a variable followed by a single common top-level directory name, such as `mnt`, `tmp`, `usr`, or `Users`.

**Step 3: `rm -rf ~/$(cmd)`.** Suppose the command substitution at the end produces no output. The leftover target is your home directory, and that leftover is the path Claude Code checks.

**Step 4: `rm -rf "\\"`.** No variable is involved here. The target consists only of backslashes, and Git Bash on Windows interprets a lone backslash as the current drive's root. Claude Code flags this form on all platforms.

| Target | What it can become |
| :- | :- |
| `"$1"/*` | A removal from the filesystem root |
| `"$TMPDIR/mnt"` | `/mnt` |
| `~/$(cmd)` | The home directory |
| `"\\"` | The current drive's root |